Many natural language processing tasks can be measured with clear-cut, objective metrics, but summarization often cannot. What counts as a good summary varies with the reader, which makes evaluation subjective and notoriously hard. A developer planning to summarize legal documents with Claude handles this by deciding, ahead of building, which qualities the output will be judged on. These agreed standards are the project's success criteria.